Before a budget meeting, a general manager wants a single view of where each of the plant's untested systems stands and what should happen next.

The connector options step of the `onboarding` skill in Claude for Manufacturing produces one table with one row per named system and four columns: System, What exists, Route and Next step. Two of its sample rows read:

| System | What exists | Route | Next step |
|---|---|---|---|
| SolidWorks | No vendor MCP found | Export (already running) | Nothing needed; revisit if a vendor MCP appears |
| Homegrown MES | Nothing published | Export (already running) | The plant's own developer is the source of truth |

The route always takes one of three values: `custom-connector`, export (already running), or planned, which means the plant has said it is moving systems.